# Decision guide: plain user messages or an interactive Zoom bot?

Zoom offers two ways to put messages into Team Chat. The Team Chat API acts as an authenticated user, and the Chatbot API acts as a bot. The questions below draw on `build-zoom-team-chat-app`, the Team Chat skill in the partner-built Zoom plugin for Claude.

**Do you need to manage channels and messages as a person would?** Choose the Team Chat API. The skill credits it with five key features:

- sending messages to channels or direct messages
- listing the user's channels with their metadata
- creating public or private channels from code
- posting threaded replies to specific messages
- editing or deleting messages

**Must the integration respond when someone talks to it?** Choose the Chatbot API. Its `bot_notification` webhook event fires when a user messages the bot or uses a slash command. The skill identifies it as the event for processing commands and for connecting an LLM.

**Should messages contain structure or controls?** That also points to the Chatbot API, whose message cards are assembled from components. Match the need to the component:

| Need | Component |
|---|---|
| Title and subtitle | `header` |
| Plain text | `message` |
| Key-value pairs | `fields` |
| Buttons | `actions` |
| Colored sidebar grouping | `section` |
| Images with links | `attachments` |
| Horizontal line | `divider` |
| Text input | `form_field` |
| Select menu | `dropdown` |
| Date selection | `date_picker` |

**Make the choice early.** The skill warns that the two integration types are not interchangeable. Picking the wrong one mismatches authentication, scopes and endpoints, and the implementation fails.